Every failure in a city parks department's Slack cleanup script prints the same line: "Something went wrong, call Dev." The script clears Claude's data from channels for finished playground projects, and the developer wants error messages that send staff to the right help.

The status code from Remove Slack Channel, an endpoint of the Claude Tag API (beta, Claude Enterprise organizations only), decides the split. On a `400`, the message should point to the channel removal rules, part of the Claude Tag channel and workspace rules, which cover setup, removal, and Enterprise Grid. For other failures, it should point to Claude Tag API troubleshooting.

Two known behaviors are worth adding as hints. The API usually refuses a removal while Claude is on in the channel, and requests using the `slch_` ID of an already removed channel return `404`.